**Scope of Anthropic's guidance on the Data Processing Addendum**

Anthropic's guidance on viewing and accepting the Data Processing Addendum (DPA) is about its commercial products, for example Claude for Work and the Claude API. It explains that the DPA is built into the Commercial Terms of Service and is accepted along with them, while use through a third-party platform follows that platform's terms. Consumer products, such as Claude Free and Claude Pro, fall outside this guidance and are addressed separately.